**Q: When does `claude plugin eval` not show the trust prompt?**

Claude Code skips `Trust this plugin directory?` in three situations:

- The directory is already trusted, because you accepted that prompt earlier or trusted it in an interactive `claude` session.
- The target you pass is the name of an installed plugin or of a skills-directory plugin.
- You add the `--trust-plugin` flag.

Reserve `--trust-plugin` for a plugin you would run on your own machine. The flag removes the question, but the eval still loads the plugin's skills, hooks, and agents and runs as you. For an untrusted directory outside these three cases, Claude Code asks before loading anything, or exits 1 when it has no way to ask.